# Questions and answers: permission rules and prompts in Claude Code 2.1.359

*How do I deny WebFetch for a site and everything under it?*
Begin the domain with a dot. Claude Code 2.1.359 (January 5, 2027) changed `WebFetch(domain:…)` rules in `permissions.deny` and `permissions.ask` so that `.example.com` stands for the site and its subdomains.

```json
{
  "permissions": {
    "deny": ["WebFetch(domain:.example.com)"]
  }
}
```

*And for all ports of a host?*
In the same two lists, the release made `example.com:*` mean every port.

*My SDK app has a matching allow rule. Why did a Bash command still reach `canUseTool`?*
Look at the command's syntax. For SDK apps and the GitHub Action running outside auto mode, 2.1.359 began sending commands with rare syntax like `{{json .State}}` to `canUseTool`, or denying them, regardless of a matching allow rule.

*I edited a settings file during a session and made a mistake. Why did my allow rules stop working while my hooks still ran?*
That was the behavior this version introduced. The file's last good version stayed in force until the mistake was fixed, and it included the hooks but left out the allow rules.

*What happens if I type a word at a permission prompt?*
At tool and network permission prompts, typing anything other than "yes", such as "stop", and pressing Enter began answering No. The typed words were placed in the message box. Screen reader mode was excluded from this change.